Within days of Claude Code's release, an entire development team at one small European software company had adopted it, according to an Anthropic case study. Across the wider organization, staff had been using Claude.ai since launch. The company was Pelanor, which also builds its customer-facing FinOps platform for understanding cloud spending on Claude, so Claude is integrated throughout its operations.